**Worked example: a weather tool asks for a username**

This trace follows the ephemeral tool workflow of Model Context Protocol proposal SEP-2322 (Multi Round-Trip Requests, created 2026-02-03, status Final; the current MCP specification is authoritative for later changes). An ephemeral tool accumulates no state on the server. The scenario is contrived to show the flow.

Step 1. The client sends `tools/call` with `"id": 2`, naming the tool `get_weather` with the arguments `{"location": "New York"}`.

Step 2. The server needs a GitHub username, so it answers under the same `id` with one incomplete response, which terminates the original request:

```json
{
  "jsonrpc": "2.0",
  "id": 2,
  "result": {
    "resultType": "input_required",
    "inputRequests": {
      "github_login": {
        "method": "elicitation/create",
        "params": {
          "mode": "form",
          "message": "Please provide your GitHub username",
          "requestedSchema": {
            "type": "object",
            "properties": { "name": { "type": "string" } },
            "required": ["name"]
          }
        }
      }
    },
    "requestState": "foo"
  }
}
```

Step 3. After prompting the user, the client issues a new tool call that carries the answer and the state:

```json
{
  "jsonrpc": "2.0",
  "id": 3,
  "method": "tools/call",
  "params": {
    "name": "get_weather",
    "arguments": { "location": "New York" },
    "inputResponses": {
      "github_login": { "action": "accept", "content": { "name": "octocat" } }
    },
    "requestState": "foo"
  }
}
```

Step 4. The server replies with `"id": 3`, `"resultType": "complete"` and the weather report as the final content.

The `id` moved from 2 to 3 because the retry MUST have a different JSON-RPC `id` from the first call. The two calls are completely independent, and whichever server processes the second one finds everything it needs inside that request. The string `"foo"` went back unchanged: the client must treat `requestState` as an opaque blob that it never interprets, and echoing it is what allows the server to remain stateless.